# Decision guide: who can raise a Claude Code spend limit

Usage credits pay for additional usage on paid Claude plans. On a plan with included usage, `You've hit your monthly spend limit` tells you two things: the request needed usage credits, and those credits have reached a spend limit. Credits are needed when one of the plan's usage windows has run out, or when only credits pay for the request, as with a model that bills to usage credits.

The message names the limit that blocked you, and the text after the `·` says what to do.

| Limit named | What the message tells you to do |
| :- | :- |
| `your monthly spend limit` | Raise it in claude.ai usage settings |
| `your individual spend limit` | Ask your admin for a higher limit |
| `your org's monthly spend limit` | Visit https://claude.ai/admin-settings/usage |
| `your team's shared budget` | Ask your admin to raise it at https://claude.ai/admin-settings/usage |
| `your channel's monthly spend limit` | Go to an org owner or channel manager |

Organizations with usage-based billing see `usage limit` where the table says `spend limit`, as in `You've hit your individual usage limit`.

**On Pro, Max or Ultra**, increase the monthly spend limit under Settings > Usage on claude.ai, or run `/usage-credits`.

**On Team or Enterprise**, increase it under Organization settings > Usage if you manage billing. Otherwise ask an admin; `/usage-credits` sends that request for you.

**For a team's shared budget**, the limit is a pool that an admin assigned to a group you belong to. The message leaves the group unnamed.

**For a channel limit**, the budget covers only the Slack channel where the session runs, and the organization may still have budget elsewhere. An org owner or the channel's manager raises it on claude.ai, in the channel's Claude settings.